`title` and `metadata` are two optional descriptive parameters on Claude Managed Agents session creation. `title` is a string, a human-readable name that appears in logs and dashboards. `metadata` is an object holding key-value pairs that the user provides. This TypeScript call to the beta SDK sets a title:

```ts
const session = await client.beta.sessions.create({
  agent: agent.id,
  environment_id: environmentId,
  title: "Hello World Session",
});
```